**Execution time billing for the code execution tool**

Execution time is the billing unit for the Claude API's code execution tool when the request contains neither `web_search_20260209` (or later) nor `web_fetch_20260209` (or later). It is tracked separately from token usage, so it is not part of the input and output token counts. A minimum of 5 minutes applies to execution time.